**Q: My cleanup script sometimes runs twice, and it might send the same request to remove a service account from a workspace both times. Is that a problem with the Claude API?**

Repeating the request is fine, because removal through the Delete Service Account Workspace Member endpoint is idempotent. An idempotent operation has the same effect whether it is performed once or several times, so a second identical request leaves the membership as the first one left it. The endpoint is:

```
DELETE /v1/organizations/workspaces/{workspace_id}/service_accounts/{service_account_id}
```

Every attempt, including a repeat, needs an OAuth access token with the `org:admin` scope, from `ant auth login --scope org:admin` or a workload identity federation rule. Admin API keys are not accepted.